"It said optional, so I skipped it," explains a new hire at an escape-room booking company. His session was created without complaint, but the company's private codebase never appeared for the agent to read.

He left `authorization_token` off the `github_repository` resource in Claude Managed Agents (beta). The field is optional because public repositories clone without it. A private repository does need it, and the timing hides the mistake: with no token, the clone fails after the session is created. The fix is a GitHub token with the `repo` scope, which cloning private repositories requires. In Python:

```python
resources = [
    {
        "type": "github_repository",
        "url": "https://github.com/escape-co/bookings",
        "authorization_token": "ghp_your_github_token",
    },
]
```

A fine-grained personal access token limited to the minimum permissions is the recommended kind, rather than one with broad account access.